**Could we avoid the beta label by picking the right cloud? We'd like to offer Enterprise Frontier Safeguards to customers on whichever platform has it furthest along.**

No platform gets you past beta. Enterprise Frontier Safeguards (EFS) for customer traffic, which places eligible customers' safety data in a bucket that you or they hold, has beta status on all five platforms that list support: the Claude API, Claude Models on Google Cloud (Anthropic managed), Claude Models on Google Cloud (Google managed), Amazon Bedrock (bedrock-runtime) and Claude Platform on AWS. Each lists one API, the Messages API.

The platforms do differ in model coverage and setup steps. Bedrock and the Google managed offering, for instance, list only Claude Fable 5.2, 5.1 and 5.